**A second account and key for embeddings**

A project that already calls the Claude API still needs another credential before it can create text embeddings, the lists of numbers that represent a text's meaning for semantic search. Embedding generation isn't something Anthropic currently provides, so the developer registers a separate account with the embedding provider, obtains an API key there (getting started is free), and places the key among the project's environment variables. That provider, as recommended by Claude Academy, is VoyageAI.